**After approving an increase request, do I still have to POST the new cap separately?**

No. In the Spend Limits API for Claude Enterprise, one call to `POST /v1/organizations/spend_limit_increase_requests/{id}/approve` covers both steps for a pending request. It writes a per-user spend limit for the requester at the `amount` you supply, and it moves the request to `approved`. The row it writes is the same per-user row that `POST /v1/organizations/spend_limits` writes.

The reverse does not hold: setting a limit directly leaves a pending request pending, so use the approve endpoint when there is a request to resolve. Authenticate with an Enterprise Admin API key that has the `write:spend_limits` scope. Claude Platform (Claude Console) organizations don't have access to this API.